**Q: So the similar marks step in Anthropic's ip-legal `/clearance` skill tells me whether customers would confuse my mark with an existing one?**

No, it stops short of that. In the claude-for-legal repository, the skill states that the purpose of the similar marks check is to "find potentially confusingly similar prior marks," and that deciding whether confusion is likely is the attorney's call. What you get is a set of prior marks for a lawyer to examine. The skill does have Claude walk through likelihood-of-confusion factors later in the workflow, but the instruction there is to flag each factor and never conclude. It never concludes "not confusingly similar," and it never concludes that a mark is clear.